**Can the shell tool be given a custom name?**

A developer offering Claude a shell through the Claude API might want to label the tool `shell` or `terminal`. Anthropic's built-in tool for shell commands doesn't allow that choice: its `name` field has to be exactly `bash`. Only one other field is required alongside it, `type`, which carries the version. Together the two make up the bash tool definition, written here as the `tools` argument for `client.messages.create` in the Python SDK:

```python
tools=[{"type": "bash_20250124", "name": "bash"}]
```